**Why an old conversation appears shortened or as a text file**

Seeing only the opening and most recent messages of an old conversation in Claude means it was a very long chat from the Claude Science app, and the complete text sits in a file in the same project. Finding a text file in place of a conversation means that chat couldn't be added as a chat. Otherwise, chats brought over from the standalone app pick up where you left off, unless your organization runs Claude Science in Cowork only.